**Writing a prompt for feedback analysis in Claude**

*What should I actually type? Is "analyze this feedback" enough?*

A stronger prompt tells Claude two things: which feedback sources to read and which questions you want answered. For sources, you might name Intercom conversations from the past 90 days, a CSV of NPS survey responses and PDF notes from user interviews. For questions, these four work well:

- What issues keep showing up across different feedback sources?
- When people ask for different things, are they pointing to the same underlying need?
- Which complaints seem most urgent, based on how users describe them?
- What is worth prioritizing, and what is noise?

You can finish the prompt by describing the output you want, such as an Excel workbook organized by theme.